**Q: I edited gateway.yaml for my Claude apps gateway on AWS and ran terraform apply, but nothing changed. And do secret rotations need the same treatment?**

The Terraform module in `examples/gateway/aws/terraform` (anthropics/claude-code) does not build the container image, and `gateway.yaml` is baked into that image. A config edit reaches the container only through a rebuilt image. To ship a config edit or a new gateway version, rerun the docker build and push under a new tag, then bump `image_tag` and apply. The tag must be new because the ECR repository's tags are immutable.

Secrets are different. A secrets-only rotation rolls the service without a rebuild, because the ECS task definition stamps a hash of the managed secret values.